# Code review: a gateway's over-budget response for Claude Desktop

The change under review makes an LLM gateway reject Claude Desktop requests once a user's monthly budget is spent. It sends status `429` with this body:

```json
{
  "type": "error",
  "error": {
    "type": "billing_error",
    "message": "You hit your monthly limit. Usage limit resets next month."
  }
}
```

**Comment 1: the status code delays the error.** On a `429`, Claude Desktop can keep retrying for about three minutes or longer before the user sees an error, unless the response carries `x-should-retry: false`. After that, the Code tab shows **Server is temporarily limiting requests** and the Claude tab shows **Stopped by a limit**. Switch to `402`, which Claude Desktop doesn't retry. When the gateway accepts requests again, the user's next message in that same session succeeds.

**Comment 2: the text contains phrases that the app matches.** Claude Desktop looks for certain phrases in errors and can substitute its own card or text when it finds one. This message has two of them, "hit your monthly limit" and "usage limit". Others to keep out include "hit your limit", "out of usage", "budget exceeded", and "credit balance is too low".

**Suggested replacement**, returned with HTTP `402` as a Messages API error body:

```json
{
  "type": "error",
  "error": {
    "type": "billing_error",
    "message": "You reached your monthly spend limit of $500. Ask your manager for an increase."
  }
}
```

The revised wording has none of those phrases, and `402` is the status that a gateway uses to get its own spend limit message shown in Claude Desktop.